A company policy that contradicts a new regulatory requirement gets the same rating as one that doesn't address it: both count as a Full gap. When the policy handles one part of the requirement and misses another, the gap is Partial, and when it already covers the requirement the gap is None. These three labels, None, Partial and Full, are how the `policy-diff` skill grades the distance between a regulation and a policy. The skill belongs to the regulatory-legal plugin in Anthropic's claude-for-legal repository.